Initial posture is the tenth and last intake step of the `/matter-intake` skill in the litigation-legal plugin (anthropics/claude-for-legal). It produces a one-paragraph theory of the matter that answers three questions: "What's our story?", "What's theirs?" and "What's the pivot fact?" The step then sets the initial posture to one of four values:

```
fight | settle | investigate | wait
```